Kwame, a graduate student in economics, put a recurring alarm in his phone to repurchase his Claude subscription on the last day of every month so that he would not be cut off while writing his thesis.

The alarm does nothing that the subscription does not already handle. A Claude Pro subscription, the paid plan for individuals, is set by default to renew automatically when each billing period ends, whether that period is monthly or annual. Automatic renewal keeps access to Pro features uninterrupted, so Kwame does not have to buy the plan again. The same default means that the subscription continues until he acts: if he decides to stop after submitting his thesis, he can cancel the paid plan at any time.